Wei runs Claude Code through his company's gateway and is reading release notes before approving an upgrade. He noticed that version 2.1.329 took away a fallback for requests that ask for a longer output than the gateway allows, and he wants to know whether that is still the case.

The request value involved is `max_tokens`. Claude Code had an automatic retry for when `max_tokens` exceeds a model's or gateway's limit. Version 2.1.329 removed that retry, and Claude Code 2.1.330 reverted the removal, so the automatic retry is back.

For Wei this means 2.1.329 lacks the retry, while 2.1.330 has it again, both for a limit set by the model and for one set by his gateway.